**`CHANGELOG.md` in a self-hosted Claude Managed Agents archive**

`CHANGELOG.md` ships in the new release's archive for self-hosted Claude Managed Agents and has an entry for each release. When upgrading, read the entry for every release later than the one you run, since that is where less common changes appear. Watch for security fixes that call for replacing keys. For the upgrade steps themselves, use Anthropic's published upgrade procedure in place of the changelog's.